# Worked example: two weeks of hourly Messages API usage

A team maintains an existing integration with the Claude API's legacy Messages usage report, `GET /v1/organizations/usage_report/messages`, and wants fourteen days of usage hour by hour. (New integrations should use `GET /v1/organizations/analytics/usage`.)

**Step 1: size the request.** The report groups usage into time buckets. Daily buckets are the default, so hourly data needs `bucket_width=1h`. Fourteen days make 336 hours. At this width `limit` defaults to 24 hours and cannot exceed 168, so one response cannot cover the period. For comparison, `1d` defaults to 7 days with a ceiling of 31, and `1m` defaults to 60 minutes with a ceiling of 1440.

**Step 2: fetch the first page.**

```bash
curl -G https://api.anthropic.com/v1/organizations/usage_report/messages \
    -H 'anthropic-version: 2026-10-21' \
    -H "Authorization: Bearer $ANTHROPIC_API_KEY" \
    -d 'starting_at=2025-08-01T00:00:00Z' \
    -d 'bucket_width=1h' \
    -d 'limit=168'
```

**Step 3: read `data`.** The array lists buckets from oldest to newest, one for every hour and never more than `limit` on a page. An hour without traffic still appears, with an empty `results` list. A bucket's `starting_at` is inclusive and its `ending_at` is exclusive, both in RFC 3339 format.

**Step 4: follow the cursor.** When `has_more` is true, `next_page` holds an opaque token. The team sends it back in the `page` parameter:

```bash
curl -G https://api.anthropic.com/v1/organizations/usage_report/messages \
    -H 'anthropic-version: 2026-10-21' \
    -H "Authorization: Bearer $ANTHROPIC_API_KEY" \
    -d 'starting_at=2025-08-01T00:00:00Z' \
    -d 'bucket_width=1h' \
    -d 'limit=168' \
    -d "page=$NEXT_PAGE"
```

Here `$NEXT_PAGE` is the `next_page` value copied unchanged from the first response. Once no results remain, `has_more` is false and `next_page` is `null`.